Freezing webhook configuration for a role on Claude Platform on AWS takes four denied actions in its AWS IAM policy, all under the `aws-external-anthropic` prefix. Three are easy to predict: `CreateWebhook` for adding a webhook, `UpdateWebhook` for changing one and `DeleteWebhook` for removing one. With only those denied, the role's ability to regenerate a signing secret is untouched. The fourth entry, which closes that last write route under `/v1/webhooks`, is `RotateWebhookSecret`.